`/brand-voice:discover-brand` is a slash command in Brand Voice, a plugin that Tribe AI built for Claude Cowork. The plugin is published in the anthropics/knowledge-work-plugins repository on GitHub, where the command is defined in `partner-built/brand-voice/commands/discover-brand.md`. When run, it searches the enterprise platforms a user has connected for brand materials and produces a discovery report of what it found. It can be invoked on its own:

```
/brand-voice:discover-brand
```